Structured outputs, the Claude API feature for getting validated JSON responses, runs on a grammar pipeline that strict tool use also relies on. Because of that shared pipeline, the data handling terms for structured outputs extend to any tool marked `strict: true`: only the JSON schema is cached, for up to 24 hours since last use, while prompts and Claude's outputs are not stored. The zero data retention eligibility behind these terms is qualified, and restrictions apply to Covered Models.